**Can I write `"model": {"inference_geo": "us"}` in a Managed Agents session override and let the model ID come from the agent?**

The ID has to be written out again. A `model` override in Claude Managed Agents (beta) replaces the agent's `model` object in full, so it takes nothing from the original. This Python call pins one session's model requests on `claude-opus-5-6` to US inference:

```python
session = client.beta.sessions.create(
    agent={
        "type": "agent_with_overrides",
        "id": agent.id,
        "model": {"id": "claude-opus-5-6", "inference_geo": "us"},
    },
    environment_id=environment.id,
)
print(session.agent.model.inference_geo)
```

The response echoes the geography in `session.agent.model.inference_geo`, so the last line confirms the pin. The value is validated against your workspace's `allowed_inference_geos` when the session is created. If the agent sets `effort` and you want to keep it, restate that inside `model` too.